**Credential handling in the self-hosted Agent Proxy**

Credential handling in the self-hosted Agent Proxy for Claude Code covers four things: secret references, the secrets file, cloud secret managers, and the proxy's own AWS and Google Cloud identities. The proxy is in public beta and runs alone on its own Linux VM or Kubernetes pod, where it carries traffic from runners' sessions to allowed hosts. Secret references have a second role as well, since they're one of the ways to limit what Anthropic receives from the proxy.